**Timeline: data, samples and safety review in the protocol template's example text**

FDA-Clinical-Protocol-Template.md, an asset of the clinical-trial-protocol skill in Anthropic's anthropics/healthcare repository, supplies example text that protocol writers customize as needed. The examples for Section 10.1.4 (Future Use of Stored Specimens and Data) and Section 10.1.6 (Safety Oversight) can be arranged by the point in a trial at which each applies.

**At informed consent.** The informed consent includes permission to transmit data to a named Data Repository.

**At the DSMB's organizational meeting.** The Data and Safety Monitoring Board (DSMB) is the body directing safety oversight in the example. Its charter is written and reviewed at this meeting, and each data element the board needs to assess is clearly defined then. The DSMB operates under the rules of the approved charter.

**While the study runs.** Data collected for the study are analyzed and stored at a Data Coordinating Center. The DSMB meets at least semiannually to assess safety and efficacy data on each arm, and it provides its input to the study sponsor, National Institutes of Health staff or another party that the protocol specifies. Its members have appropriate expertise and should be independent from study conduct and free of conflict of interest, or measures should be in place to minimize perceived conflict of interest. During this period an individual participant can choose to withdraw consent to have biological specimens stored for future research.

**After completion.** The de-identified, archived data are transmitted to and stored at the Data Repository, where other researchers, including those outside the study, can use them. The example warns that withdrawing consent to biosample storage may not be possible once the study is completed.